`enrich-contact` is a component of the Lusha plugin for Claude. It looks up a person and returns their verified phone numbers, email and company context from Lusha, a B2B database. Its description says to use it when the user makes a request such as "look up [name]", "get me the contact info for [person]" or "find [name]'s phone number".